**Q: My Claude digest widget on Android shows content from an app I connected later, and I never tapped "Allow." Is that a bug?**

It's expected. A custom Claude for Android widget (beta on Pro, Max, and Ultra) doesn't ask for permission when it gets an app's content from a scheduled task, the recurring job Claude sets up for content like a digest. That task can use most apps you've connected to Claude, including ones you connect after it was created.

Delete the task to stop new content from arriving. Deleting the widget removes its content from the widget, but copies may remain in other places, such as the chat where you made it.